Ranked findings, one of the features of Rubrik Code Guardian, gives a team its confirmed security issues with a CVSS score attached to each. The Claude Marketplace listing for this Claude-powered AI code security service gives the reason for the scoring: the team then knows what to fix first. The scores apply to issues that have been confirmed.